Sign in with Google became usable in Claude Desktop for organizations on Claude Models on Google Cloud (Anthropic managed) with v19.28495.1, released 2026-12-15. That provider is identified in managed configuration as `anthropicGoogleCloud`. To use this sign-in method with it, an administrator gives the managed setting `inferenceCredentialKind` the value `interactive`.